**I figured archiving in Claude Managed Agents meant flipping a flag through the update call. Can't find the field, though.**

Archiving has its own endpoint. For a vault (the container of Anthropic-managed credentials) or a credential (one secret inside it), send a `POST` to the resource's path with `/archive` appended:

```
POST /v1/vaults/{vault_id}/archive                               ArchiveVault
POST /v1/vaults/{vault_id}/credentials/{credential_id}/archive   ArchiveCredential
```

The same paths without the suffix are UpdateVault and UpdateCredential, which are separate operations. From Python or TypeScript, call `client.beta.vaults.archive` or `client.beta.vaults.credentials.archive`; for a vault in Go, call `client.Beta.Vaults.Archive`. Managed Agents is in beta, and raw HTTP requests carry `anthropic-beta: managed-agents-2026-04-01`.